**I assume the Otto Travel plugin for Claude just finds options and then I go off somewhere else to actually book. Is that how it works?**

No, not according to Otto Travel's listing in the Claude marketplace. The listing says that "Otto searches, compares, and completes the booking in the conversation, then handles the changes when plans shift." That describes four jobs for a business trip: finding flights or hotels, comparing them, finishing the booking, and dealing with later changes. The booking step is explicitly placed in the conversation with Claude. The plugin's tool list matches that claim, since it includes `book_flight`, `book_hotel` and `book_car` alongside the search tools.